**Now that everyone can use their own connectors with Claude Tag, when would we still bother setting up shared ones?**

Anthropic's example is an #on-call channel. You might add Claude there to help with CI triage and response. Claude can identify and help remediate issues, even after work hours, if you set up shared connectors to your runbook, monitoring tools and deployment history. Shared connectors are the ones an admin attaches to the Slack channel. They matter here because personal connectors, which belong to an individual's Claude account, don't run unattended, and anything Claude starts on its own uses the channel's connectors.